Before switching a gardening-advice chatbot from the first-party Claude API to billing through AWS, its maintainer wonders whether prompts will be kept under different rules, and searches for a switch that turns storage off.

The rules stay the same: Claude Platform on AWS follows the data retention policy of the first-party Claude API. The option the maintainer has in mind is Zero Data Retention (ZDR), which is available on request. To get it, the organization contacts its Anthropic account representative, who can have it enabled.

One caveat belongs in that conversation. A ZDR arrangement might not extend to every model. Covered Models, a group that includes Claude Opus 5.6, require 30-day data retention unless the organization qualifies to use them under ZDR, so the maintainer should ask the representative which models an arrangement would cover.